# `speed` and `fallbacks` are rejected by the Message Batches API

`speed` and `fallbacks` are Claude Messages API parameters that cause a validation error when they appear in a request sent through the Message Batches API. `speed` controls Fast mode, which tunes synchronous latency, and that kind of latency doesn't apply to asynchronous batch processing. `fallbacks` configures server-side fallback, a feature that doesn't apply to batches either. Leave both parameters out of batched requests.